**Two "done" buttons in a trip debrief tool**

A kayak-tour operator's planning tool shows each agent run with several side conversations. One button files away a finished side conversation, and another files away the entire run. The developer greys out buttons according to a permission map, where the first is listed as an edit.

That entry needs correcting for Claude Models on Google Cloud (Anthropic managed). A run is a session, the side conversations are its threads, and archiving either one needs the IAM permission `sessions.archive`:

```
POST /v1/sessions/{session_id}/threads/{thread_id}/archive
POST /v1/sessions/{session_id}/archive
```

`sessions.update` does not authorize the thread route, so both buttons map to `sessions.archive`. They can be enabled for callers with `roles/claude.user` or `roles/claude.admin`. For `roles/claude.viewer`, which lacks the permission, both should stay grey, since Google Cloud would answer either call with HTTP 403.